**Proving a change works in the real app**

All tests are green and the type checker is quiet, yet Sam has been burned before by a signup form that passed everything and still broke for users. His habit is to build the app, start it and click through by hand after each fix.

Claude Code's bundled `/verify` skill covers that step. It confirms that a code change does what it should by building the project's app, running it and observing the result, rather than relying on tests or type checks. After Claude edits the form, Sam types:

```
/verify
```

If his project needs particular steps to build and launch, the `/run-skill-generator` skill writes a per-project skill that teaches `/verify` how to build, launch and drive the app from a clean environment.